Stakeholders who have to analyze the business impact and return on investment (ROI) of Claude Code need material to work from. An organization can supply it by tracking how Claude Code is really used and correlating those metrics with the value gained, then handing the results to them. That sequence is described in a claude.com article on cost management, "Manage costs and demonstrate ROI for Claude Code on Google Cloud."